**Q: My long agent loop drags huge old tool results along. I've always just deleted them client-side. Still fine?**

That depends on the model. On the Claude API, the server-side options are context editing and compaction. A client-side prune at natural boundaries is an option only on models that don't run the preserved thinking check. On models that do run it, a client-side edit to earlier turns also invalidates later thinking.

Whichever route you take, every edit breaks the prompt cache from that point. Skip these levers when the cleared content is still needed or when loops are short. In the August 2026 Claude Cookbook cost-optimization guide, six-turn loops never reached the tool-clearing or compaction trigger, so cost stayed essentially unchanged.